Advisor consultations in Claude Managed Agents (beta) carry their own cost. A consultation takes place when the session's primary thread asks its advisor, a separately configured model, for guidance, and it is billed at the advisor model's rates. The tokens are reported in two places: the usage of the advisor thread and the usage totals of the session. If the session has a budget, consultations draw it down at the advisor model's list price. A budget's amount is expressed in cents, so "500" is $5. Amazon Bedrock does not provide advisor models.